Retrieval Augmented Generation (RAG) applications let Claude use a company's own knowledge bases or support documents. Anthropic's Claude Cookbook guide on RAG, published July 2, 2024, noted that enterprises were increasingly building these applications to improve their workflows. It named customer support, Q&A over internal company documents, and financial and legal analysis as examples, and it indicated that many other uses exist beyond those.